**Two open problems, and I'd love to file one ticket. Can I?** *On Claude Models on Google Cloud (Anthropic managed), a contractor is having an access problem, and separately our nightly job is getting API errors from Claude.*

Those two go to different companies, so file them separately.

The contractor's trouble is about access. Google Cloud Support handles access, together with your Google Cloud account and billing: https://cloud.google.com/support.

The nightly job's failures are API errors. Anthropic Support handles those as part of Claude itself, alongside models and rate limits: https://support.claude.com/en/articles/9015913-how-to-get-support.

Both problems happen on the same product, but Google Cloud handles access to this offering while Anthropic runs the Claude API that answers the requests.